During an incident drill, a site reliability engineer named Wen cut off all active sessions for the AWS role that Claude uses. Right afterward, teammates in Slack report that every AWS request from Claude fails with 403, although the role's permissions haven't changed. Wen wonders whether someone has to reconnect the role by hand.

The role is connected through Claude Tag's federated agent access, where Claude signs in to AWS with an identity token and can reuse the credentials from that sign-in. After a role's sessions are revoked, AWS denies Claude's requests until Claude signs in again. Claude does that within about five minutes if AWS keeps answering requests with 403. Wen tells the team to expect that short gap. If the 403 continues, Wen checks whether a bucket policy, permissions boundary, or service control policy denies the action.